A support engineer named Tomás gets a ticket that quotes three identifiers from an agent run on Amazon Bedrock: one starting `agent_`, one starting `sthr_` and one starting `sesn_`. He wants to see every thread of work in that run and is unsure which identifier to feed into the request.

List Session Threads, part of Claude's beta Managed Agents API on Amazon Bedrock, takes exactly one path parameter: `session_id`, a string. It is the ID of the session whose threads should be listed. In the endpoint's example response, the session ID is the one prefixed `sesn_`, while `sthr_` marks a thread and `agent_` marks an agent. Tomás therefore builds the path from the `sesn_` value:

```
GET /anthropic/v1/sessions/sesn_011CZkZAtmR3yMPDzynEDxu7/threads
```

The session ID goes in the URL path. The query parameters, `limit` and `page`, are both optional.